# Design note: an automation job for Google-managed data controls

**Purpose.** The job applies encryption key and storage bucket settings to Google Cloud projects through Update Google-Managed Project Data Controls, a beta endpoint of the Claude API.

**Resource model.** The endpoint returns a `BetaGoogleManagedProjectDataControls` object, which holds one project's per-region keys and buckets for Claude on Google Cloud's Agent Platform. The organization has one object for every project whose ownership it has proved. Reading and updating are the only operations on it, so the job has no create step and no delete step.

**Credential.** An Admin API key is ruled out because the endpoint answers it with `403`. The credential has to identify a user or a service account. The job uses an organization-scoped API key that belongs to a service account whose organization role can update these controls, as `admin`, `owner` and `primary_owner` can. The alternative is an OAuth access token carrying the `org:admin` scope.

**Headers.** The endpoint takes `anthropic-beta`, an array of beta names, and optionally `anthropic-version`. The job sends:

```
Content-Type: application/json
anthropic-version: 2026-10-21
anthropic-beta: google-managed-data-controls-2026-09-01
Authorization: Bearer $ANTHROPIC_API_KEY
```

**Error handling.** The job branches on `error.details.error_code` in the response body, because several codes share one HTTP status. `cmek_not_approved`, `storage_not_approved`, `key_profile_mismatch` and `organization_not_eligible` all come with HTTP 400. A 403 can carry `sandbox_egress_restricted`, so the status alone does not show that an Admin API key was used. HTTP 503 accompanies `authorization_check_unavailable`. The endpoint can return the general HTTP errors too, and the job needs a default branch for them.